**Claude apps gateway upstreams: Agent Platform and Amazon Bedrock**

Claude apps gateway forwards Claude Code model requests to the upstreams you configure, and two cloud platforms carry data conditions. On Google Cloud's Agent Platform, some Claude models require you to turn on sharing prompts and responses with Anthropic. On both Agent Platform and Amazon Bedrock, Covered Models require at least 30 days of data retention by default. Claude Fable and Mythos models are examples of Covered Models.